**Q: I keep seeing "MCP" in agent tutorials. Is it some Anthropic-only plugin format, or something more general?**

It's more general than that. MCP stands for Model Context Protocol, an open-source standard for AI-tool integrations. It makes it easy to connect an agent to external systems such as databases, APIs, file systems and other specialized services.

In practice, you connect an MCP server to your agent, and the agent gains the tools that server provides. With the Claude Agent SDK for Python, for example, adding the Git MCP server gives an agent tools for working with a local repository, and adding the official GitHub MCP server gives it tools for issues, pull requests and CI/CD workflows.